**I'm new to Claude Managed Agents on Bedrock. What must I supply to create an agent, and how do I control where the model runs?**

Two things are required in the Amazon Bedrock beta. The agent's `model` must be the inference profile ID of a Claude model, for example `us.anthropic.claude-sonnet-5-5` in a US region. The agent also needs an IAM role, named in `execution_identity`, which its sessions run as unless a session names a different role.

As for location, the inference geo setting isn't offered for Claude Managed Agents on Amazon Bedrock. The prefix of the model ID, such as `us.`, `eu.` or `global.`, decides where the model runs, so choose the inference profile whose prefix matches the location you want.